**How to create a cloud environment for Claude Managed Agents in TypeScript**

Every Managed Agents session needs an `environment_id`. An environment is a reusable configuration template from which containers are started in Anthropic's infrastructure, so you define one before you create sessions. With the TypeScript SDK the call is `client.beta.environments.create`:

```ts
const env = await client.beta.environments.create({
  name: "my_env",
  config: {
    type: "cloud",
    networking: { type: "limited", allow_package_managers: true, allow_mcp_servers: true },
  },
});
```

Notice where `networking` sits. It is a child of `config`, next to `type: "cloud"`, while `name` is at the top level. This example denies outbound traffic by default and then opts in to package managers and to the agent's configured MCP servers.

The call passes no beta value. Managed Agents uses the `managed-agents-2026-04-01` beta, and the SDK attaches it to this request for you.

The REST equivalent of the create call is `POST /v1/environments`. To check the result, fetch a single environment with `GET /v1/environments/{id}`. To see all of them, call `GET /v1/environments`, which returns paginated results controlled by `limit` and `page`.

If you change your mind about the network policy later, send `POST /v1/environments/{id}` to update the environment. The new settings reach only containers started after the update. A session that already exists continues with the config it began with, so test a revised policy on a new session.